# Five mistaken beliefs about MCP tunnels on Claude Platform

**"Tunnels are only for Claude Managed Agents."** An MCP tunnel joins a workspace to private Model Context Protocol (MCP) servers, and both Claude Managed Agents and the Messages API can call those servers through it.

**"All my servers share one address."** Each server that you expose receives its own hostname beneath the tunnel domain, following the pattern `docs.<your-tunnel-domain>`. For an agent, attach the hostname in the Claude Console. For the Messages API, pass it through the MCP connector.

**"The tunnel is authenticated, so OAuth on the server adds nothing."** The three security layers are independent, and each answers a different threat. Outer mTLS with IP validation, between Anthropic and the transport provider, stops unauthorized clients from reaching the tunnel. Inner TLS from Anthropic's back end to your proxy stops the transport provider or any network intermediary from inspecting payloads. OAuth on each MCP server is the layer that stops authenticated tunnel traffic from using MCP tools without authorization.

**"It is generally available, with uptime guarantees."** The feature is in research preview on the Claude API, and you request access at claude.com/form/mcp-tunnels. It comes "as-is": Anthropic commits to no uptime, support or continuity, and may modify or discontinue it at any time. Cloudflare, the third-party provider of the underlying transport, makes no availability commitment either.

**"Zero data retention covers it."** MCP tunnels on Claude Platform are not eligible for zero data retention (ZDR). They are a research preview that uses the beta header `mcp-client-2026-11-21`.